A graduate student named Tomás is writing a course handout comparing Model Context Protocol (MCP) libraries. He wants a worked example showing how test results, support speed and documentation turn into a single rating.

SEP-1730, the MCP SDK tiering proposal created on 2025-10-29, included exactly such an example, using three placeholder SDKs:

| Input | SDK A | SDK B | SDK C |
| :- | :- | :- | :- |
| Conformance tests | 85% | 60% | 100% |
| GitHub support stats | 10 days | 100 days | 5 days |
| Documentation (self-reported) | Good | Minimal | Good |
| Tier | Tier 2 | Tier 3 | Tier 1 |

Tomás can point out that SDK A and SDK C both have good documentation, yet only SDK C reaches the 100% compliance that Tier 1 requires. SDK B falls below the 80% needed for Tier 2. Because the proposal is Final and historical, his handout should send students to the current specification for authoritative requirements.